Users who remember "Claude Code on the web" appearing in `/web-setup`, `/ultrareview` and teleport messages see different text from Claude Code 2.1.274 onward. The `/status` command's GitHub line was relabeled in that release too, and it now shows "Cloud sessions". In the three kinds of messages, the replacement phrase is "cloud session".